Five fields make up the Python request that exchanges a Linked billing customer's refresh token for new OAuth tokens, in the Claude Platform OAuth beta. The last is filled by `client_assertion()`, which loads your app's authenticating JWT from its file afresh, as every refresh requires. `CLIENT_ID` holds your app's client ID, and `tokens` holds the customer's stored tokens. One parameter must never be added to this request: `scope`.

```python
JWT_BEARER = "urn:ietf:params:oauth:client-assertion-type:jwt-bearer"
request = {
    "grant_type": "refresh_token",
    "refresh_token": tokens.refresh_token,
    "client_id": CLIENT_ID,
    "client_assertion_type": JWT_BEARER,
    "client_assertion": client_assertion(),
}
```